Hana, a student maintaining a campus open-source project, has just cloned anthropics/claude-quickstarts onto a fresh laptop. She wants to know what to install before she tries the agent that summarizes Slack and GitHub each weekday morning.

The Daily brief quickstart has two tool prerequisites. One is the `ant` CLI, version 2.0 or later, whose `ant apply` command creates the agent, environment, memory stores, vault and deployment. It has to be signed in, and either of two ways works: run the login command, or provide an `ANTHROPIC_API_KEY`.

```bash
ant auth login
```

The other is `jq`. An `ant` release older than 2.0 does not meet the requirement, so Hana would need to upgrade it first. With both tools in place, she can move on to the Slack app and the GitHub token.